**Why a non-Entra identity provider cannot use the broker**

An identity provider other than Microsoft Entra ID rules out brokered sign-in for three flows in Claude Desktop on 3P: LLM gateway, Amazon Bedrock and Workforce Identity. Brokered sign-in means authenticating through the native Microsoft component of Windows or macOS. The Entra requirement shows up as a URL pattern, `https://login.microsoftonline.com/TENANT_ID/v2.0`. That pattern is what the `issuer` field has to match, in `inferenceGatewayOidc` for the gateway, `inferenceIdpOidc` for Bedrock, or `inferenceVertexWorkforceOidc` for Workforce Identity.